**Q: Beyond raw transcript text, what does Minutes Conversation Memory put in and around each meeting file?**

A: Its listing in the Claude marketplace describes both controls and structure. On the control side, Minutes Conversation Memory records consent provenance, a record of where consent came from, in every file, and it applies sensitivity gating that agents must respect. On the structure side, it produces diarized speaker labels, which mark who said what, along with structured action items and decisions. It also provides policy-safe search over the markdown that you own, which Minutes keeps in `~/meetings/` on your machine.